**If I delete a session in Claude Managed Agents, that wipes the files I uploaded for it too, doesn't it?**

Don't count on that: uploaded files are deleted separately. Cleaning up in Claude Managed Agents (in beta) takes two actions, and both are available through the API at any time. One deletes the session, and the other deletes any files you uploaded.

A session is a running agent instance, and it is a stateful resource. Its transcript persists until you delete it, so finishing a task doesn't remove the record. If you write a cleanup job, give it one step for sessions and a second step for uploaded files.